**Monday's pass measured our baseline and Wednesday's pass tested a new lever. Which baseline do I divide by for the options table?**

Wednesday's. In a measured latency search on a Claude API workload, a pass runs a set of configurations over the same eval tasks, interleaved, and the baseline (your current setup) is always among them. The pass that tested the lever therefore has its own baseline, and the Result entry in the options table is the ratio to that one.

Give the ratio with its interval, since a bare ratio is an incomplete entry. After it come quality and then cost per task, matching the column header `Result: seconds, quality, cost`.